The gaps list in the Claude for Manufacturing `onboarding` skill reports what is still missing after setup, and it has to name every affected skill that the degradation map lists. Naming only the most affected skill is not enough. The skill's own example is a missing connector for the CMMS, the plant's maintenance system: that gap affects `breakdown-diagnosis` and also the maintenance-work-orders-in-progress line of `daily-production-report`, among others.